Before launch, the developer of a bike-share fleet tool server wants evidence that it rejects bad credentials. So far he has only seen it succeed with good ones.

His MCP server receives access tokens that a self-hosted Claude Managed Agents deployment obtains by trading workload authorization grants, the JWTs that it signs. The operator's tests try only the authorization server's `agent_id` and `scope` checks, so the MCP server needs two tests of its own.

First, he takes a working token, swaps two letters near its end, and sends it to the MCP server. Next, he sends a valid token that was issued for another audience. Each request must get `401`, the status for a missing or invalid token. The first test shows that the server verifies or introspects tokens, and the second shows that it checks the audience.